**Q: I heard Claude Code Security was only in limited beta when Anthropic's founder guide came out. Is that correct, and what does it do?**

Yes. Anthropic's "The Founder's Playbook: Building an AI-Native Startup" notes that Claude Code Security was a limited beta release at the time of the ebook's publication, and it tells founders to check current availability before building it into their workflow.

Claude Code Security scans codebases for security vulnerabilities and suggests targeted patches for human review. The guide presents it as going further than a first-pass security review by Claude, and says it surfaces issues that traditional methods often miss.